**Q: Default and max for `maxTokens` on `$.model.complete` in a Claude Code mod? I assumed it used whatever the model can output.**

That assumption is wrong for the default. If your mod doesn't set `maxTokens`, `$.model.complete` uses 1024. A mod that needs a longer completion from this mods API method has to set `maxTokens` itself.

You can raise `maxTokens` up to 64,000 or the model's output limit. The model's output limit matters for the upper bound, then, but it isn't what you get when you leave the value out. If your mod asks `$.model.complete` for something long, such as a detailed summary, set a `maxTokens` above 1024 that fits the expected length.